**Getting a Java project ready for Claude Managed Agents**

Java applications reach Claude Managed Agents through the Anthropic Java SDK. Three steps take a project from nothing to a working client.

First, add the SDK to the Maven build. The group is `com.anthropic`, the artifact is `anthropic-java`, and the version used here is `3.24.0`:

```xml
<dependency>
    <groupId>com.anthropic</groupId>
    <artifactId>anthropic-java</artifactId>
    <version>3.24.0</version>
</dependency>
```

Second, construct the default client. The class is `AnthropicOkHttpClient`, in the package `com.anthropic.client.okhttp`:

```java
import com.anthropic.client.okhttp.AnthropicOkHttpClient;

var client = AnthropicOkHttpClient.fromEnv();
```

No key appears in that code. `fromEnv()` looks for credentials in the surrounding environment and can use the `ANTHROPIC_API_KEY` variable, the `ANTHROPIC_AUTH_TOKEN` variable, or a profile created by running `ant auth login` with the Anthropic CLI. For local development this is the preferred approach, and an API key should not be written into the code.

Third, find the right part of the client. Managed Agents resources sit in the SDK's beta namespace, so each call begins with `client.beta()`:

| Resource | Accessor |
|---|---|
| Agents | `client.beta().agents()` |
| Environments | `client.beta().environments()` |
| Sessions | `client.beta().sessions()` |

An agent is the persistent object that holds the model, system prompt and tools. A session is created afterwards and refers to an agent that already exists. An environment is created with its own configuration, such as cloud networking settings.